**The "Use secret references from your self-hosted agent proxy" checkbox**

**Use secret references from your self-hosted agent proxy** is a checkbox on the claude.ai custom connector form. You need it to save a secret reference, a `secret:<id>` credential whose value stays with the self-hosted Agent Proxy. The form shows it under these conditions:

- You have permission to manage your whole organization, which is wider than the permission that saving a reference needs.
- You're adding a credential to a Claude Tag bundle, or replacing a bundle credential's secret.
- One of your organization's self-hosted environments has an Agent Proxy key that isn't revoked or expired.